The recommended Claude Code workflow for building a feature has three steps. First, feed context into Claude by having it read the relevant files. Second, tell Claude to plan a solution. Third, ask Claude to implement the solution, at which point it writes code based on the context and planning work you have already done together.